"Why pay attention to three requests when one could hold all the instructions?" asks a colleague reviewing Mei's code. Mei works on a cooking site that uses the Claude API to choose a seasonal ingredient, collect notes about it and write a recipe introduction. Her colleague wants all three merged into a single prompt.

Mei's design is a chaining workflow, in which a large task is split into smaller steps that run in order. Its key benefit over one big prompt is focus. When Claude receives one specific task at a time, it can concentrate on doing that task well instead of juggling several requirements simultaneously. In Mei's version, the request that picks the ingredient deals only with that choice, and the request that writes the introduction deals only with the writing.